**Q: Claude Code blocked me on a spend limit. How do I tell whether it's mine, my team's, or the whole org's?**

Read the words after `You've hit`. When a request needs usage credits and those credits have reached a spend limit, Claude Code names the limit that blocked you, for example:

```text
You've hit your monthly spend limit
You've hit your individual spend limit
You've hit your org's monthly spend limit
You've hit your team's shared budget
You've hit your channel's monthly spend limit
```

The text after the `·` says how to get it raised. For example, the individual limit message continues with `ask your admin for a higher limit`.

On organizations with usage-based billing, the message says `usage limit` in place of `spend limit`, as in `You've hit your individual usage limit`.